# Traditional thought leadership production compared with Pressmaster

Thought leadership is content in which founders and executives publish their own perspectives to build credibility. Anthropic's case study of Pressmaster, a startup that generates such content with Claude, contrasts the older process with the one on its platform. All figures below come from that case study.

**Effort and cost for one author**
- *Traditional:* Hour-long interviews every week, several rounds of editing and approval cycles, followed by separate repurposing for LinkedIn, newsletters and other channels. One long-form piece could run $500 to $2,000 before anyone handled distribution.
- *Pressmaster:* One 10-minute interview session yields long-form pieces along with native content for multiple channels.

**Elapsed time**
- *Traditional:* One to three weeks for the full content stack.
- *Pressmaster:* A 90%+ reduction in content production time. CEO and co-founder Raoul Plickat put it at well over 90 percent.

**Corporate marketing teams**
- *Traditional:* Scheduling executive interviews, collecting input, drafting, revising and approving a single piece could take one to two months.
- *Pressmaster:* Same-day turnaround. A team interviews leadership, generates a first draft and sends it for approval in the same motion, quickly enough to answer policy changes, market shifts and industry developments as they happen.

**Agencies and freelancers**
- *Traditional:* This category of work previously wasn't economically viable.
- *Pressmaster:* An independent operator managed 15 to 25 clients by sending interview prompts, collecting insights and leaving generation and repurposing to the system. Small teams of three handled as many as 50 clients.